**Can the uploader get past a scan block?**

Having uploaded a skill doesn't give a user in a Claude Enterprise organization the ability to lift a block on it. An override by the uploader is possible only if that person is a Primary Owner or an Owner, or holds a role whose Libraries permission is "Can manage." For any other uploader the skill stays unusable. Such blocks come from **Skill and plugin security scanning**, which stops skills with malicious content.